Dmitri wants a snappier one-line pitch for his accounting plugin in the Claude directory, and he has been hunting through the developer portal for a text box to retype it.

A plugin listing's name and short description come from the plugin's own files: `plugin.json` and the README of the version that is live. To change them, Dmitri edits those files and publishes a new version by pushing to the branch or tag the directory tracks. The commit goes through validation and the security scan like any other release, and if he sets `version` in `plugin.json` he raises it too.

One exception could leave his new wording unused. If an Anthropic reviewer edited the name or the short description during review, the listing keeps the reviewer's text for that field.